Drafting an investment committee memo is one of the private equity workflows covered in anthropics/financial-services, a GitHub repository published by Anthropic. The repository warns that such a memo is a draft of analyst work, staged for human sign-off and review by a qualified professional, and that it is not investment advice. The slash command that produces the draft is called `ic-memo`; it belongs to the private-equity vertical plugin and is defined in `plugins/vertical-plugins/private-equity/commands/ic-memo.md`.